**We saw that the Admin API's reveal_token call for tunnels is marked deprecated. Our production job uses it every day. Is it already broken, or do we have time?**

It hasn't stopped working. Existing integrations that call Reveal Tunnel Token at `/v1/organizations/tunnels/{tunnel_id}/reveal_token` keep functioning as long as they send `anthropic-beta: mcp-tunnels-2026-05-19` and use the `org:manage_tunnels` scope.

That support is temporary. It lasts only for the migration window, and the endpoint will be removed after the window closes. Use the time to move your job to the replacement, `/v1/tunnels` on the Claude API, which calls for the `anthropic-beta: mcp-tunnels-2026-06-22` header and a WIF token with the `workspace:manage_tunnels` scope.